Chess students love the sidebar in Bogdan's coaching app that shows the model's reasoning about each position. He is upgrading to Claude Opus 4.7 and wants the sidebar to keep working. He also relies on a prompt that limits commentary to two sentences.

`/claude-api migrate`, a subcommand of the `claude-api` Agent Skill bundled with Claude Code, covers both concerns. Claude Opus 4.8 and Claude Opus 4.7 have a silent default around thinking summarization. When an app surfaces reasoning to users on those models, the migration opts back in with this setting:

```text
thinking.display: "summarized"
```

The migration also flags prompts that might behave differently on the target model, in four categories: length control, tool triggering, subagents and instruction following. Bogdan's two-sentence rule is a length-control prompt, so it falls into the first category.